**I'm getting ready to run my first parameter sweep with Claude for Manufacturing. What does the skill need, and where does each piece come from?**

The design-space-explore skill lists five inputs. The base model comes through a live CAD connection to the document open in Autodesk Fusion on the desktop. The parameters to vary, with their ranges, come from you as the engineer, in conversation. Constraints come from you in conversation and from the trade study definition. Trade study targets and criteria come from the definition held by the `trade-study-report` skill, or from a document in M365. Prior variants and results come from documents in M365.